The `/claude-api` command is followed by a request in plain language and has Claude help build with Claude Sonnet 5.6. This request migrates an existing project:

```text
/claude-api migrate this project to claude-sonnet-5-6
```

This one asks for a list of what would break and tells Claude to leave the code unedited:

```text
/claude-api list what breaks moving to claude-sonnet-5-6. Don’t edit code.
```

The command also handles updating a project's prompts for Claude Sonnet 5.6 and building a small new app on it.